The **Claude Code** button on a plugin's listing at claude.com/marketplace copies an install command for that plugin. The command is in shell form, so you run it in your shell rather than typing it as a slash command in a session, and it points at Anthropic's official marketplace, `claude-plugins-official`:

```bash
claude plugin install <name>@claude-plugins-official
```